# Checklist: keeping Claude Tag out of channels on Slack Enterprise Grid

Claude Tag's **Blocked channel patterns** list normally stops Claude from reading or responding in any Slack channel whose name matches, even when a member invites it. On Enterprise Grid, that result is conditional.

**Scope.** This checklist applies when the Claude app is installed for the entire Slack organization and the channel belongs to one workspace. Channels shared across workspaces, or created at the Grid organization level, are handled separately.

**Confirm all three conditions:**

- [ ] The pattern is on the **Slack** page. The list is in the **Channels** group of the **Advanced** tab under **Claude's access > Channels**, and it exists on both the **Slack** page and each workspace's page. Every workspace inherits patterns from the **Slack** page and can add to them but not remove them.
- [ ] The Grid is paired with the `enterprise_` code.
- [ ] No other Claude organization is paired to a workspace in the Grid.

With all three confirmed, you can rely on the pattern, which also takes priority over any auto-join pattern matching the same channel.

**If any condition is false or unconfirmed,** don't depend on the pattern alone. In each channel Claude should stay out of:

- [ ] Open the channel's page on the **Channels** tab under **Claude's access**, and turn off **Enable Claude Tag in this channel** at the top of the **General** tab. You don't have this switch if the **Slack** page shows **Respond in channels**.
- [ ] Take Claude out by running this command in the channel:

```
/remove @Claude
```

A member can add Claude back after the removal.